**The demo cannot find the credentials**

Jonas, a data analyst trying an agent project on his laptop, has installed everything and already holds a key for Claude. Yet the program complains that his key is missing. The project is the Autonomous Coding Agent Demo in Anthropic's claude-quickstarts repository, and its README lists this problem as "API key not set".

The fix is to make sure `ANTHROPIC_API_KEY` is exported in the shell environment. Having a key is not enough, because setting this environment variable is one of the demo's prerequisites. Jonas exports it with his own key in place of the placeholder, then starts the demo:

```bash
export ANTHROPIC_API_KEY='your-api-key-here'
python autonomous_agent_demo.py --project-dir ./my_project
```

The first line sets the variable, and the second launches the demo with `./my_project` as the project directory.